**What comes back after creating a memory store**

Attaching a new memory store to a Managed Agents session requires its unique identifier, a string of the form `memstore_...` found in the `id` field of the creation response. That response, from the Claude API's beta Create a Memory Store endpoint, also gives the store's `name`, `description` and `metadata`, a `type` of `"memory_store"`, and three RFC 3339 time fields: `created_at`, `updated_at` and `archived_at`. Together these eight fields make up the `BetaManagedAgentsMemoryStore` object.